"What did our tokens cost, and how many did we go through?" An administrator who gets that request from a manager needs organization-level consumption and spend in one place. Counts of Claude Code commits or lists of active users do not answer it, because those are product analytics. Anthropic tracks token usage and costs for an organization through the Usage and Cost Analytics API, and an administrator can use it whether the organization is a Claude Console organization or a Claude Enterprise organization.